The `cache_control` field, set to `{"type": "ephemeral"}` on the last tool of a Claude API `tools` array, caches the tool-definitions prefix from the first tool through the marked one. In this request only `get_time` carries the marker, yet `get_weather` is cached too:

```json
{
  "tools": [
    {
      "name": "get_weather",
      "description": "Get the current weather in a given location",
      "input_schema": {
        "type": "object",
        "properties": {
          "location": { "type": "string" }
        },
        "required": ["location"]
      }
    },
    {
      "name": "get_time",
      "description": "Get the current time in a given time zone",
      "input_schema": {
        "type": "object",
        "properties": {
          "timezone": { "type": "string" }
        },
        "required": ["timezone"]
      },
      "cache_control": { "type": "ephemeral" }
    }
  ]
}
```